More than 750 workspaces in a Claude API telemetry destination's list restricts how its scope can be edited. In that situation, an update that sends `workspace_ids` or switches the scope's type is refused. The scope determines which workspaces the destination, an OTLP/HTTP endpoint for OpenTelemetry spans, covers. It is changed with the `workspaces` parameter of the beta endpoint `POST /v1/organizations/telemetry_destinations/{destination_id}`, written in the form used on create.